Viktor builds the customer portal for a broadband provider. He needs to show subscribers the code to read out to a technician, and to update the page when the technician arrives or leaves.

A Zoom Cobrowse SDK customer session emits events that a page subscribes to with `session.on(...)`, using the `session` object supplied to the `ZoomCobrowseSDK.init` callback. The zoom-cobrowse-sdk skill (partner-built Zoom plugin, anthropics/knowledge-work-plugins) shows five of them:

```javascript
session.on("pincode_updated", (payload) => {
  alert(`Share this PIN with agent: ${payload.pincode}`);
});
session.on("session_started", () => console.log("Session started"));
session.on("agent_joined", () => console.log("Agent joined"));
session.on("agent_left", () => console.log("Agent left"));
session.on("session_ended", () => console.log("Session ended"));
```

The `payload.pincode` value from `pincode_updated` is the PIN the customer shares and the agent should use to join. For customer/agent demos, the skill says to treat it as the only user-facing PIN. Otherwise the agent desk often fails with `Pincode is not found`, code `30308`.